`ThinkingConfigAdaptive` is the Claude C# SDK class that selects adaptive thinking when an instance is assigned to the request's `Thinking` property. Paired with an effort level, it gives control over the balance of cost and quality. The effort level is set within `OutputConfig`, using `Effort.Low`, `Effort.Medium`, `Effort.High` or `Effort.Max`.

```csharp
Thinking = new ThinkingConfigAdaptive(),
OutputConfig = new OutputConfig { Effort = Effort.High },
```